The developer of a catering app describes every booking with a Pydantic class named `Order`. To get Claude's answer in that shape, she converts the class into a JSON schema by hand and sends the resulting dict with each request. She is now moving to the `anthropic` Python SDK 1.x and wonders whether the conversion step is needed.

It works if the dict is placed in `output_config` on `client.beta.messages.create()`. Because the schema comes from a Pydantic model, the `parse()` helper is usually the better choice: it takes the class directly through `output_format`.

```python
# Works in 1.x
client.beta.messages.create(..., output_config={"format": {"type": "json_schema", "schema": Order.model_json_schema()}})

# Usually better
client.beta.messages.parse(..., output_format=Order)
```

A type such as a Pydantic model is the one form of `output_format` that the 1.x helpers still take, so the value passed to `parse()` is the class name `Order`.